Somewhere in a large recruiting-assistant codebase on Claude Opus 5.5, something edits past conversation content, and the developer does not know where to look. Preserved thinking on the Claude API verifies replayed `thinking` blocks only when the conversation before them is unchanged, and a failure is called a prefix break.

Three clues narrow the search. The API's diagnosis header names the break with a `pattern` word and a `kind`, for example `system_rerendered` with `system_changed`. The `prefix_diff.py` script uses the same word and adds an attribution line saying what changed:

```
system[i] changed at char N
```

The script's `--scan` option then reports leads to code that likely causes the break, in this case time and environment reads near prompt builders, or templates rendered per request. Those leads are heuristic, so the developer checks them against the attribution line.